An organization whose managed settings require the Claude Code sandbox may still want Claude to work with the iOS Simulator pane on desktop. The key that permits this is `allowMobileSimulatorToolsOutsideSandbox`. It belongs in the organization's deployed managed settings alone; `~/.claude/settings.json`, `.claude/settings.json` and `.claude/settings.local.json` fall outside its scope.